A human resources director was deciding whether to mandate one AI tool or hand employees several and watch what they chose. She looked for a company that had described taking the second path.

PayPal described it in a quote in its Claude case study on claude.com: "In 2025, we gave our employees access to the leading AI tools and let the results speak for themselves." The quote then gave PayPal's sign of success: "What tells me Claude has become a trusted collaborator at PayPal is that our people now turn to it as an everyday thought and execution partner." The evidence offered was employee behavior, with staff using Claude day to day for thinking and for getting work done. The same study counted more than 12,000 PayPal employees using Claude.